Claude's reply text reaches a Java program inside content blocks, so displaying it means visiting each block and printing the text where there is a text block. With the Anthropic Java SDK and a `Message` response stored in `message`, this JDK 25 style statement does it:

```java
message.content().forEach(contentBlock ->
    contentBlock.text().ifPresent(textBlock -> IO.println(textBlock.text())));
```

The calls involved are `content()` for the blocks, `contentBlock.text().ifPresent(...)` for the presence check, and `textBlock.text()` for the text to print.